A CI pipeline for an invoice-sorting tool runs Anthropic's `ant` CLI with nobody at a browser. It authenticates with Workload Identity Federation, the method meant for non-interactive workloads such as CI, servers and containers. The federation rule needs a workspace ID, so the engineer exported `ANTHROPIC_WORKSPACE_ID`, but the value never reaches the exchange.

Without a profile, `ant` doesn't pass `ANTHROPIC_WORKSPACE_ID` into the exchange. The workspace ID belongs in a federation profile, a named set of saved `ant` settings, under the key `workspace_id`. `ANTHROPIC_PROFILE` must then be set to that profile's name. Given an existing federation profile called `ci`:

```sh
ant profile set workspace_id wrkspc_01... --profile ci
ANTHROPIC_PROFILE=ci ant models list
```

`ant profile set` edits only existing profiles, so `ci` has to be there first. An exported `ANTHROPIC_API_KEY` or `ANTHROPIC_AUTH_TOKEN` would override it and should be unset.